A Claude Code session can pause at startup when its provider is missing from the organization's stored list of permitted providers. Claude Code may be waiting for its background fetch of server-managed settings so it can recheck against the current list before it refuses. A failed fetch ends in refusal of the session. The setting being checked is the cached `allowedProviders` list.